**How `claude plugin install --marketplace` treats new and existing marketplaces**

The Claude Code shell command `claude plugin install <plugin> --marketplace <source>` (v2.1.292 or later) reuses a marketplace you already added from that source. When the marketplace is new, it is added under the same organization policy checks that govern `claude plugin marketplace add`. The new marketplace is declared in your user settings, and passing `--scope project` doesn't change that. Before the plugin installs, the terminal reports the addition:

```text
Added marketplace: <name> (declared in user settings)
```